**Q: Got a Bash example for Claude Code that edits a single field in an MCP form answer without breaking the rest?**

Register a command hook on `ElicitationResult`, the event that runs after a user responds to an MCP server's request for input. This script uses `jq` to append `@example.com` to `username`:

```bash
#!/bin/bash
input=$(cat)

if [ "$(jq -r '.action' <<<"$input")" = "accept" ]; then
  jq '{hookSpecificOutput: {hookEventName: "ElicitationResult", action: "accept", content: (.content + {username: (.content.username + "@example.com")})}}' <<<"$input"
fi
```

The `if` acts only when the user accepted, because the hook also runs on declines and cancels and its `action` replaces the user's. The `.content + {...}` expression keeps the other fields, since the returned `content` replaces all of the user's values. In every other case the script prints nothing, so the response goes through unchanged.